It is review season at a veterinary clinic group, and Tomás, a practice manager, wonders whether one tool can handle the scattered jobs on his desk. One of them is a note about a technician that says only "needs to step up."

Anthropic's human-resources plugin includes the `performance-review` skill, and its description names four occasions for using it. The first is when review season kicks off and someone needs a self-assessment template. The second is writing a manager review for a direct report. The third is prepping rating distributions and promotion cases for calibration, where a group discusses a team's proposed ratings. The fourth is turning vague feedback into specific behavioral examples.

Tomás's thin note about the technician fits the fourth case, and the full write-up he owes her fits the second. He reaches the skill by typing `/performance-review`.